**Getting a prose answer while tools stay in the cached prefix**

Sometimes an agent on the Claude API should reply in plain text, for instance to a follow-up such as "Is this loss covered under the policy?", while its tool definitions remain in the cached prompt prefix. The request keeps its `tools` argument and adds one parameter that turns tool calls off, as in this Python SDK call:

```python
client.messages.create(
    model=MODEL,
    max_tokens=512,
    tools=TOOLS,
    tool_choice={"type": "none"},  # keep tools in the cached prefix; answer in prose
    messages=[{"role": "user", "content": "Is this loss covered under the policy?"}],
    cache_control={"type": "ephemeral"},
)
```

The parameter responsible is `tool_choice` with type `none`.